Ingrid uses an agent to tidy a photo archive, and much of its work is renaming and moving files. It used to do so without interruption, but after an upgrade her app's approval prompt appears for every move.

She runs the Claude Agent SDK for TypeScript in the `acceptEdits` permission mode. Release 0.3.340 changed that mode to no longer cover `mv`. A move command now goes to `canUseTool`, the callback through which an app answers permission requests, unless a rule allows it.

To restore unprompted moves, Ingrid adds a rule that allows the command, such as:

```
Bash(mv *)
```

Without such a rule, her `canUseTool` callback decides on each `mv` command that the agent tries to run.